**PagerDuty roles and key types for the Claude Tag connector**

The PagerDuty Admin and Account Owner roles are the ones that can create a general-access API key, the key type intended for the Claude Tag PagerDuty connector. People without either role see only User Token keys in PagerDuty. A User Token key does work with the connector, with one consequence to keep in mind: it inherits the permissions of the user it belongs to.